**`deck-writer` in the Pitch Agent template**

`deck-writer` is a leaf worker (a subordinate agent handling one part of the job) in the Pitch Agent managed-agent template, which Anthropic publishes in the GitHub repository anthropics/financial-services. It is the template's Write-holder, the one worker given the `Write` tool. Its full toolset is `Read`, `Write` and `Edit`. It has no connectors, so CapIQ and Daloopa, which the other workers use, are not attached to it.